# Self-test: Anthropic TypeScript SDK releases, 2023 to 2024

These questions cover early versions of the Anthropic TypeScript SDK (anthropic-sdk-typescript).

**Which release took `anthropic-beta` and `x-api-key` out of the param types?**
Version 0.12.0, on 2023-12-21. The removal of those two headers was a breaking change.

**What did version 0.26.0 add?**
Released on 2024-08-14, it brought the prompt caching beta to the API and streaming helpers to the client.

**When did browser usage become supported?**
One week after 0.26.0, in version 0.27.0 (2024-08-21).

**Did message batches and batch deletion arrive together?**
No. The message batches API came in version 0.29.0 (2024-10-08), and the delete endpoint for message batches came in version 0.34.0 (2024-12-20).

**Which versions added haiku models?**
Two did. Version 0.18.0 (2024-03-13) added a haiku model, and version 0.32.0 (2024-11-04) added a new one.

**Which model arrived in version 0.24.0?**
The `claude-3-5-sonnet-20240620` model, on 2024-06-20.

**How did retry behavior change in October 2023?**
Version 0.6.5 (2023-10-11) began retrying on 408 Request Timeout and handled `retry-after` values that contain a date. Version 0.8.0 (2023-10-24) then switched retries to exponential backoff, meaning progressively longer waits between attempts.

**What did version 0.28.0 change about retries?**
As of 2024-10-04, the client sent a retry count header, and developers were allowed to override it.

**Put these in order: browser usage, exponential backoff, message batches, prompt caching beta.**
Exponential backoff (0.8.0), prompt caching beta (0.26.0), browser usage (0.27.0), message batches (0.29.0).